**Q: If my Claude Agent SDK call doesn't raise `ResultError`, the review succeeded, right?**

The Claude Cookbook's scheduled repository reviewer doesn't assume so. `ResultError` is the exception that the Python SDK raises for a terminal error result, and the notebook adds a second check after catching it. A run counts as incomplete when its result subtype is anything other than "success", when its `session_id` is None, or when its structured payload (the reply that follows the output schema) is empty. In those cases the notebook prints its failure marker and raises a `RuntimeError`:

```python
if second.subtype != "success" or second.session_id is None or not second.payload:
    print(f"REVIEW-CYCLE-INCOMPLETE stage=run-2 subtype={second.subtype}")
    raise RuntimeError("run 2 did not complete")
```

`second` is the notebook's record of the follow-up run. The first run gets the same check.